In the Claude Console, the Usage page can lag behind your activity in Claude Models on Google Cloud (Anthropic managed), the Claude API run by Anthropic and reached through a Google Cloud project. Usage data may need a few minutes to appear. If the page is empty just after your first API call, wait those few minutes and check it again.